**Needs certificate** and **Ready** mean very different things on the page of a Claude Enterprise MCP tunnel in claude.ai. The first describes a block on traffic: Claude sends the tunnel no requests for as long as the page shows it. The second is easy to overread, because it doesn't show whether the tunnel client is connected. Check that connection separately.